**My Zoom Video SDK web app failed with `INSUFFICIENT_PRIVILEGES`. What does it mean, and what other error types should I expect?**

That value means the operation needs a host or manager. It is one of seven values in `ErrorTypes`, the TypeScript union of error types in the Zoom Video SDK for Web. A duplicated operation gives `INVALID_OPERATION`, an unavailable service gives `INTERNAL_ERROR`, and a timeout gives `OPERATION_TIMEOUT`. Not being in a meeting corresponds to `IMPROPER_MEETING_STATE`, wrong parameters to `INVALID_PARAMETERS`, and a locked property to `OPERATION_LOCKED`.

```typescript
type ErrorTypes = 
 | 'INVALID_OPERATION'      // Duplicated operation
 | 'INTERNAL_ERROR'         // Service unavailable
 | 'OPERATION_TIMEOUT'      // Timed out
 | 'INSUFFICIENT_PRIVILEGES' // Need host/manager
 | 'IMPROPER_MEETING_STATE' // Not in meeting
 | 'INVALID_PARAMETERS'     // Wrong params
 | 'OPERATION_LOCKED';      // Property locked
```